A report that two Claude API requests did not diverge is a statement about their structure, and it should not be taken as proof that the prompt cache was read. The comparison is made regardless of the actual cache outcome. To see the outcome, check `usage.cache_read_input_tokens` on the same response. Pairing that number with the `diagnostics` result is the intended way to interpret cache diagnostics.